Before approving an experiment, a lab head asks his student where a key conclusion came from. The student got it from an AI system, and the lab head will not accept it unless he can trace why those particular papers were used.

On FutureHouse's Claude-powered platform, that trail is visible. Anthropic's case study says that researchers using the platform can see why specific citations were chosen and what reasoning lies behind a conclusion. This creates provenance, a traceable origin for a claim, which scientific work demands. FutureHouse's Skarlinski described the design like this: "Our agents function like next-generation search tools that not only process vast amounts of data but also explain their reasoning." The case study says those explanations let scientists make informed decisions about experimental paths, which is the decision the lab head is facing.